**Asking an MCP server what "py" could become**

Suppose a user has typed `py` into the `language` argument of a prompt named `code_review`, and the Model Context Protocol (MCP) client wants suggestions. The client identifies the prompt in `ref` and puts the argument's name and its current text in `argument`:

```json
{"jsonrpc": "2.0", "id": 1, "method": "completion/complete", "params": {"ref": {"type": "ref/prompt", "name": "code_review"}, "argument": {"name": "language", "value": "py"}}}
```

Required `_meta` request metadata is left out here and must be added before sending, as the 2026-07-28 MCP specification demands of every request. The JSON-RPC method carrying these params is `completion/complete`.